**Computer use (beta) in the new unified Claude experience**

Computer use (beta), in Organization settings > Capabilities, lets Claude use a user's computer through Claude Desktop. It is off by default and is rolling out to organizations gradually. Enterprise admins can grant it to members of a role in Organization settings > Roles > Capabilities. Those members also need Chat and Cowork unified, the capability for the new unified Claude experience that merges chat and Cowork, either from the same role or from another one.